`client.beta().sessions().resources()` is the beta accessor in the Anthropic Rust SDK (anthropic-sdk-rust) for the resources of a Managed Agents session. Its five methods are `retrieve`, `update`, `list`, `delete` and `add`. No method on it is named `create`, so a new resource goes onto a session through `add`. That method takes `ResourceAddParams`, sends `POST /v1/sessions/{session_id}/resources`, and yields a `BetaManagedAgentsFileResource` once the call is awaited.

```rust
// params: ResourceAddParams
client.beta().sessions().resources().add(params).await
// POST /v1/sessions/{session_id}/resources
// awaited type: BetaManagedAgentsFileResource
```